Two reads are needed whenever the `crm-autopilot` skill, from Anthropic's small-business plugin, wants Salesforce data that reaches beyond a parent lookup or a single level of child subquery, and its report states that this happened. Going from a contact to its account, or from an opportunity to its account, fits in one read. So does fetching an opportunity's contact roles. The skill's Salesforce reference lists arbitrary joins in one read as something this path cannot do and ties the limit to what SOQL, the Salesforce query language, covers.